Each morning a surf shop's website posts a short wave report written by Claude from buoy readings. The reports stopped appearing in late October 2025, and the logs show an error on every call even though nobody had deployed anything. The configuration file names a Claude Sonnet 3.5 model.

The cause was a model retirement. Anthropic retired the Claude Sonnet 3.5 models on October 28, 2025, and from that day all requests to them returned an error. Their deprecation had been announced earlier, on August 13, 2025. Retrying or rewording the prompt cannot help, because the error applies to every request that names one of these models.

The repair is to point the configuration at a model that is still served. The Models overview page describes the options, and the Model deprecations page is where deprecation details are kept.